**Q: I've embedded the campaign URL in WebViews and injected the bridge handlers. I assume the Zoom plugin's "Virtual Agent Campaign Web and Mobile Wrapper" flow still has steps left before I'm finished?**

It does, two of them. In this use case from the partner-built Zoom plugin for Claude, step five is to apply URL governance, meaning rules for how links get opened, and to apply it consistently. The cases it names are `_self`, `_blank` and `window.open`. Step six, the last, is to release with shared monitoring for engagement start/end metrics. Both steps fit the purpose of the flow, which is one Zoom Virtual Agent campaign strategy across a website and native mobile wrappers.